**Q: Our errors get logged in Sentry, and I keep copying them over to Claude Code by hand. Is there a way for Claude to go find those bugs itself?**

Yes, the sentry-mcp server covers this. It is an existing MCP server, where MCP is the Model Context Protocol that Claude Code uses to reach external services. With sentry-mcp connected, Claude in Claude Code can automatically discover bugs that are logged in Sentry and fix them. Claude Code has an MCP client built in, so you connect a server like this one by stopping any running session, adding it with `claude mcp add` (a name and the server's start command), and restarting Claude Code.